**Building the address for a memory store deletion on Amazon Bedrock**

Two values are needed to form the URL that deletes a memory store through the Claude API on Amazon Bedrock: an AWS region and the store's ID. The region goes into the hostname, between `bedrock.` and `.amazonaws.com`, while the ID closes the path. Anthropic's sample writes them as `$AWS_REGION` and `$MEMORY_STORE_ID`:

```
https://bedrock.$AWS_REGION.amazonaws.com/anthropic/v1/memory_stores/$MEMORY_STORE_ID
```

That URL, called with DELETE, reaches the beta Delete a Memory Store endpoint, whose effect is permanent.